**Retry larger or repair what arrived**

Two recovery routes exist when a streamed Claude response runs out of output tokens partway through a tool parameter. One is to send the request again with a higher token limit. The other is to keep the fragments received so far and repair the partial input. The choice belongs to the application, which first has to recognize the situation. It does so by checking the response's stop reason: the value `max_tokens`, named after the request parameter to raise on a retry, means a parameter may have been cut off midway.